A freight-tracking company runs Claude through Claude Platform on AWS, with workspaces in two AWS regions. Its monthly spend script calls one regional endpoint, and the total omits half the workspaces.

The cause is regional scope. With the Usage and Cost Analytics API (in beta) on Claude Platform on AWS, each request covers only the workspaces in the AWS region of the endpoint being called. To cover the whole organization, the script must call each region's endpoint.

Both endpoints are available there: `GET /v1/organizations/analytics/usage` for token and request counts, and `GET /v1/organizations/analytics/cost` for cost in USD. Requests go to the Claude Platform on AWS base URL and use its authentication in place of an Admin API key. AWS IAM authorizes them through the `ListAccountUsage` and `ListAccountCost` actions, so the script's IAM identity needs to be allowed the relevant actions.